A developer is building an interactive map of AI platform features, drawn as a tree in which child nodes can inherit labels from their parents. Under Claude Managed Agents she adds a node for agents that write programs to run many other agents. She has to decide whether its HIPAA label is inherited or needs a value of its own.

Inheritance gives the right result. The node is dynamic workflows, a beta feature that an agent's `multiagent` block turns on or off through its `workflows` setting. Claude Managed Agents is not eligible for HIPAA, and that status applies to all of its sub-features. Dynamic workflows are therefore "Not eligible" for HIPAA too.

No exception is listed for HIPAA. The exception for self-hosted Managed Agents under Legacy ZDR concerns zero data retention (ZDR) only, so it stays off this label.